**A five-step plan for an existing codebase**

The ticket says only "stop reprocessing the same text on every call." It concerns a fitness-class scheduling assistant that has run on the Claude API for months, and nobody remembers exactly what goes into each request.

Prompt caching fits the goal. It reuses a prompt's unchanged beginning up to a `cache_control` marker, called a breakpoint. Adding or optimizing it in existing code takes five steps:

1. Trace where `system`, `tools` and `messages` are built, and identify every input that flows into them.
2. Classify each input by stability: never changes, per session, per turn or per request.
3. Check that the rendered order matches the stability order, with stable content first.
4. Place breakpoints at stability boundaries.
5. Audit for silent invalidators, such as a timestamp early in the prompt.

Ordering is checked before any breakpoint is placed, because markers can't compensate for volatile content that renders too early.